**Hi! I'm building a review screen for Claude Managed Agents. Once my user clicks yes or no on a paused tool call, what do I send back to the session?**

Send a `user.tool_confirmation` event, the client event that approves or rejects a tool call awaiting permission. It takes three fields besides `type`. `tool_use_id` identifies the call and holds the tool-use event's own `id`. `result` is either `'allow'` or `'deny'`. `deny_message` is optional and is used only with `result: 'deny'`, so leave it off when the user clicks yes.

In the TypeScript SDK, a "no" click looks like this:

```ts
await client.beta.sessions.events.send(session.id, {
  events: [{
    type: 'user.tool_confirmation',
    tool_use_id: event.id,
    result: 'deny',
    deny_message: 'Run the tests before deploying.',
  }],
})
```

Here `event` is the tool-use event that arrived with `evaluated_permission === 'ask'`.